# Decision guide: which credential should a Claude API caller use?

The choice of credential for the Claude API depends mostly on where the code runs.

| Where the code runs | Credential |
|---|---|
| Local development | Sign in with the `ant` CLI using `ant auth login` (recommended) |
| Local development, alternative | An API key in `ANTHROPIC_API_KEY` |
| CI, or a server with an identity provider | Workload Identity Federation |

**If you pick the CLI sign-in.** `ant` is Anthropic's command-line tool. After `ant auth login` succeeds, the Anthropic SDK and the CLI use those credentials with no further setup, unless `ANTHROPIC_API_KEY` is set. Raw cURL requests need the credential passed by hand, as the sign-in's access token in a bearer header:

```bash
-H "Authorization: Bearer $(ant auth print-credentials --access-token)"
```

This header takes the place of `x-api-key`. The request still carries `content-type: application/json` and `anthropic-version: 2026-10-21`, and its JSON body is unchanged.

**If you pick an API key.** Export it as an environment variable:

```bash
export ANTHROPIC_API_KEY="sk-ant-..."
```

The export lasts for the current shell session only, so a newly opened terminal won't have it. Both the SDK and the `ant` CLI read the variable automatically.

**If you have done both.** The automatic use of a CLI sign-in holds only while `ANTHROPIC_API_KEY` is not set. A developer who wants the SDK to use the sign-in should check that the variable is absent from the shell where the program runs.